**Q: Pinging the Claude API just to keep a prompt cache alive sounds wasteful. On Claude Fable 5.1, wouldn't the 1-hour cache be cheaper?**

Usually not, in Anthropic's tests. Claude Fable 5.1 prices a cache read at 0.025x the input price, while cache writes keep the standard multipliers. At launch prices, that meant $0.25 per million tokens for a read, against $12.50 for a 5-minute write and $20 for a 1-hour write.

A keep-alive request (`max_tokens: 0` on the unchanged prefix every 4 minutes) re-reads the prefix, so it costs little. The extra you pay for 1-hour writes ends up as the larger bill.

Long gaps reverse this. With 45-minute pauses between turns, the keep-alive requests cost more than the 1-hour write premium.